# How to fetch one spend limit increase request from the Claude API with curl

The Claude API's Get Spend Limit Increase Request endpoint returns a single spend limit increase request when you already hold its ID. It is a `GET` call to `/v1/organizations/spend_limit_increase_requests/{spend_limit_increase_request_id}`.

**Step 1: put the ID in the URL.** The endpoint has exactly one path parameter, `spend_limit_increase_request_id`. It is a string, and it identifies which spend limit increase request you want back. Store it in a shell variable named `SPEND_LIMIT_INCREASE_REQUEST_ID` so that the command can be reused for different requests.

**Step 2: supply a credential.** The call below authenticates with a Bearer token: the `Authorization` header carries the word `Bearer` followed by the value of `ANTHROPIC_API_KEY`.

**Step 3: decide on the version header.** The `anthropic-version` header is an optional string on this endpoint. The command below sends it with the value `2026-10-21`.

**Step 4: run the command.**

```bash
curl https://api.anthropic.com/v1/organizations/spend_limit_increase_requests/$SPEND_LIMIT_INCREASE_REQUEST_ID \
    -H 'anthropic-version: 2026-10-21' \
    -H "Authorization: Bearer $ANTHROPIC_API_KEY"
```

The quoting in that command differs between the two headers. The version header is a fixed string, so single quotes are enough. The `Authorization` header sits in double quotes because the shell has to expand `$ANTHROPIC_API_KEY` before curl sends it; inside single quotes the literal variable name would go out instead of the key. No method flag is needed, since curl issues a `GET` when it is given only a URL and headers.